**Error codes of Archive Service Account**

The Claude API's Archive Service Account endpoint, `POST /v1/organizations/service_accounts/{service_account_id}/archive`, can return two error codes, and both come with HTTP status 403:

- `api_key_requester_unconfirmed`
- `sandbox_egress_restricted`

Each code appears as the value of `error.details.error_code` in the response body. The list is not exhaustive of possible failures, because the general HTTP errors that any method can return also apply to this endpoint.